**Q: What does `run_velocity_analysis` do from preprocessing through veloVI training, and with which settings?**

In the veloVI reference of the scvi-tools skill (Anthropic's bio-research plugin), this pipeline function filters and normalizes, computes moments, registers the count layers, and then trains. The code uses `scv` for scvelo:

```python
scv.pp.filter_and_normalize(
    adata,
    min_shared_counts=20,
    n_top_genes=n_top_genes
)

scv.pp.moments(adata, n_pcs=30, n_neighbors=30)

scvi.model.VELOVI.setup_anndata(
    adata,
    spliced_layer=spliced_layer,
    unspliced_layer=unspliced_layer
)

model = scvi.model.VELOVI(adata)
model.train(max_epochs=max_epochs, early_stopping=True)
```

The values `min_shared_counts=20`, `n_pcs=30` and `n_neighbors=30` are fixed in the function body. The gene count and epoch limit come from the function's arguments, which default to `n_top_genes=2000` and `max_epochs=500`. A code comment says that the moments are needed for some visualizations. Early stopping is switched on for training.